# Design note: wrapping the Compliance API's Delete project call in an internal tool

This note records four decisions for a tool that calls `DELETE /v1/compliance/apps/projects/{project_id}` in Anthropic's Compliance API to remove Claude projects. The endpoint accepts only projects without attached chats.

**The confirmation prompt lists the full scope.** The operation is a hard delete of the project together with all associated data. So that operators see what goes with it, the prompt names the sync sources, all role assignments, all project documents and files, and, where RAG is enabled, the knowledge base.

**The version header is always sent.** Of the endpoint's two defined headers, both strings, only `x-api-key` is marked optional. `anthropic-version` has no such marking, so the tool attaches it to every request.

**`type` is displayed when present, never required.** The response may include `type`, a constant string whose purpose is to confirm the deletion. Its value is `"claude_project_deleted"`, which is also its default. Because the field is optional, the tool's parser does not fail when it is missing.

**Records are keyed on `claude_project_id`.** The response also contains `id`, but that field is deprecated in favor of `claude_project_id`. Nothing is lost by ignoring `id`, as its value always equals that of `claude_project_id`. The tool stores one column for the deleted project's ID and fills it from `claude_project_id`.